**A status feed goes quiet after switching to Claude Opus 5.5**

Consider an app that lists what an agent says between its tool calls so users can follow along. After the agent moves to Claude Opus 5.5, or to certain other models, on Claude Managed Agents (beta), the longer notes might stop appearing. Prompting the agent to write every update as one short sentence is the remedy. The cause is visible in the event stream: in place of an `agent.message` event with the note, the client receives a textless `agent.thinking` event.